**Progress updates on Claude Opus 5.6**

Progress updates are status messages during long agentic tasks, and Claude Opus 5.6 writes them on its own. Applications built for Claude Opus 4.6, 4.5 or 4.1 may force such messages on a fixed schedule, for example after every three tool calls. When migrating that code, drop the forced schedule and prompt for progress updates in its place.